A public library wants its kiosk to place holds on books, one action at a time, for however many titles a patron names. The developer already has `tools` (the tool definitions), `messages` (the history) and a `run_tool` function, and needs the skeleton that joins them.

A single-call agentic loop in Python on the Claude Messages API does this. It sends a first request, handles one `tool_use` block per response, records both turns, and repeats the request with identical arguments.

```python
import json
import anthropic

client = anthropic.Anthropic()

def ask():
    return client.messages.create(
        model="claude-opus-5-6",
        max_tokens=1024,
        tools=tools,
        tool_choice={"type": "auto", "disable_parallel_tool_use": True},
        messages=messages,
    )

response = ask()
while response.stop_reason == "tool_use":
    tool_use = next(block for block in response.content if block.type == "tool_use")
    result = run_tool(tool_use.name, tool_use.input)
    messages.append({"role": "assistant", "content": response.content})
    messages.append({"role": "user", "content": [{
        "type": "tool_result",
        "tool_use_id": tool_use.id,
        "content": json.dumps(result),
    }]})
    response = ask()
```

Only the first tool request in each response is read here, which is why the `tool_choice` setting goes on every call.